While tidying configuration for a hotel group's booking agent, Amélie wants to reorder its helper agents alphabetically. None of the entries states a version, and she wonders whether moving them is harmless.

It is not purely cosmetic. In the Anthropic Terraform provider's `anthropic_beta_agent` resource, which defines a Claude Managed Agents agent, these helpers are `agent` entries in `multiagent.multiagent_20261001.subagents.enabled.predefined_agents`. An entry without `version` stays at the version that was latest when the agent was added. Removing `version` from an entry keeps the current version. However, an omitted version moves to the latest when the entry's `id` or its position in the list changes.

Reordering would move each repositioned entry to the latest version. To hold a helper at a specific version, Amélie can state it before she moves the entry:

```terraform
{ agent = { id = anthropic_beta_agent.pricing.id, version = 2 } }
```